**In my Go app on Claude Opus 4.8, only some requests think, so I handle thinking only on that path. Is that OK on Claude Opus 5.6?**

Not anymore. Thinking is always on with Claude Opus 5.6, so your code should handle thinking blocks in every Messages API response and budget for the tokens they use. Those tokens count toward `MaxTokens` in Go (`max_tokens` in the API).

If your app shows users the thinking, or the text between tool calls, request summaries with `Display`. That is the C# and Go name. It's `display_` in Ruby and `display` elsewhere.

These steps apply to migrations from Claude Opus 5, 4.8, 4.7, 4.6, 4.5, 4.1, Claude Sonnet 5.5, and Claude Sonnet 5.